More context is sometimes needed before an administrator can judge a risk detection finding in Claude Managed Agents. Take a support triage agent flagged for obeying instructions hidden in a ticket: the administrator might want to see what came before and after the excerpted evidence. The entire session can be read from within the finding. Open an excerpt first, then click **Open session**.